**Pull request: show our legacy eval runs in the full hill-climb viewer**

*Problem.* Our nightly eval harness predates our use of the claude-api skill's `/claude-api hillclimb` loop. It saves raw content blocks and token `usage` in its own directory structure, which differs from the layout the report builder expects. We want the features of the full viewer, `build-report.mjs`, without rewriting the harness.

*Approach.* The full viewer accepts a differently shaped run directory through a small adapter, written according to `shared/evals/report/SCHEMA.md` and handed directly to `render()`. Adapters of this kind usually run to a few dozen lines, and this one is in that range. Adapters are a full-viewer feature, so this change does nothing for the lite builder.

*What the adapter does.*

- Assembles `Turn[]`, the conversation turns, from our raw content blocks.
- Computes `RepResult.perf`, the performance figures, from `usage`.
- Declares our metrics.

*How to review.* Each of the first two jobs has a visible symptom when it goes wrong.

1. Open any transcript. It should appear as distinct turn cards. A single blob of text indicates a trace-format problem, so look at the `Turn[]` assembly first.
2. Read the newest round's row in the Summary tab and in the status table. Every metric and perf column must be present, plausible and consistent with what that round changed. The latest round added a rule about when to search, so the tool-call column is expected to move. If it is flat, treat that as a bug in the pipeline and hold the report back until it is explained.